A skill that hardcodes last Tuesday's specifics works only on last Tuesday. To avoid that, each piece of an owner's task can be classed as something constant (sequence, sources, output format, rules), something that changes between runs (dates, names, amounts, the file, the customer) or something the owner decides, which turns into an approval gate. These three classes are labelled Fixed, Varies and Judgment in `build-agent`, the skill in Anthropic's Small Business plugin for building new skills from repeated tasks.